**Writing a review checklist for patches that fix invalidated thinking on Claude Opus 5.5. What outcomes should it cover?**

Three. Each patch targets an attribution line, one edit that `prefix_diff.py` printed for the pair of Claude API requests where a conversation's preserved thinking first broke.

1. The line goes to MATCH: keep the patch.
2. The pair diff looks the same as before: either the diagnosis was wrong, or the slice of replayed conversations never exercised that code path. For a missed path, extend the slice; don't stretch the claim.
3. The line clears but the quality eval moves: record the change and revert it. The exception is a change made for safety, which is recorded without being reverted.